**Spaces and dots are out, service prefixes are in**

An identifier such as `slack.send message` can't label a user-defined Claude API tool, because only letters, digits, underscores and hyphens are allowed, with a length of 1 to 128 characters. `slack_send_message` fits, and it also shows which service the tool belongs to, just as `github_list_prs` does. Prefixing by service is recommended once tools span multiple services or resources, since selection remains unambiguous as more tools are added, and it matters most of all with tool search. The rule applies to the `name` field, whose regex is `^[a-zA-Z0-9_-]{1,128}$`.